A C# utility at a shipping insurer crashes on one field. It reads the origin of each Claude setting for a Slack channel, expects a single object every time, and meets an array for the standing guidance.

The array is intended. In the Claude Tag API (a beta available to Claude Enterprise organizations only), `instructions` combines text from several levels, so its entry in `sources` (`Sources` in C#) is a list. The list names every level that contributes text, broadest first. When no level contributes, the list is empty.

What the list can contain depends on the read. A read of stored values, the default, can name only the channel or workspace itself. To see all contributing levels, the utility sends `include_inherited=true` (`IncludeInherited` in C#). It should deserialize this one source as a list and handle an empty one.